Looking at the numbers in a Voyage AI embedding helps identify the data type that was requested. One-byte integers from 0 to 255, one per dimension, correspond to `uint8`, while one-byte integers from -128 to 127, one per dimension, correspond to `int8`. Four-byte single-precision floating-point numbers correspond to `float`, which is what Voyage AI returns by default and which gives the highest precision and retrieval accuracy. All three are values of the `output_dtype` parameter, and which data types are available depends on the Voyage AI model.